**Q: I'm putting together my first Claude skill and I have a logo, a PowerPoint template and a font lying around. Am I right that those belong in the assets directory?**

Yes. The skill-creator skill in Anthropic's financial-services repository gives nearly those examples for a skill's `assets/` directory: `assets/logo.png` for brand assets, `assets/slides.pptx` for PowerPoint templates, `assets/font.ttf` for typography and `assets/frontend-template/` for HTML/React boilerplate. Its listed use cases are templates, images, icons, boilerplate code, fonts and sample documents that get copied or modified. The guide names two benefits. Output resources stay separate from documentation, and Claude can use the files without loading them into context.